**Q: What goes at the very end of the mitigation plan when I use the risk assessment part of Anthropic's bio-research plugin?**

The last item is a list called Decision Points. In the Risk Assessment and Assumption Analysis reference (Skill 2) of the scientific-problem-selection skill, Claude produces a 2-page Risk Assessment Document, and page 2, the Risk Mitigation Plan, closes with scheduled checkpoints. Each names a month, the assumptions to evaluate then, and the call to be made. The template reads:

```
- **Month X:** Evaluate [assumptions A, B] → Go/Pivot/Stop decision
- **Month Y:** Evaluate [assumptions C, D] → Go/Pivot/Stop decision
```

So every checkpoint ties particular assumptions to a date and ends in one of three outcomes: continue, change direction, or halt.